Three property claims sit on an insurance adjuster's desk: a dented roof, a burned-out electrical panel and a coastal home damaged in a past storm season. For each one he needs to look backward at severe weather, and tomorrow's outlook is of no use to him.

The Vaisala Xweather plugin in the Claude marketplace provides historical weather intelligence alongside real-time and forecast weather. Three of its tools carry `historical` in their names:

```
xweather_get_historical_hail
xweather_get_historical_lightning_strikes
xweather_get_historical_tropical_cyclones
```

The names refer to past hail, past lightning strikes and past tropical cyclones, one for each of his files. For the roof claim, the historical hail tool is the relevant one, since the plugin's other hail tool, `xweather_get_forecast_hail_threats`, belongs to the forecast group. He can add the plugin with the "Add to Claude" link on its listing.